**Q: Finance already has plenty of models for numbers. What problem was Hebbia's Matrix built for?**

Matrix targets qualitative work on unstructured, proprietary documents, which is where the information that gives finance customers an edge usually sits. Such documents have been harder to analyze at scale than the structured, quantitative data finance already models well, and Hebbia built Matrix to make that analysis systematic. One use is a data room with thousands of documents, where the job is finding the relevant signal, citing it and drafting each section of an investment memo. Another is analyzing every document in a credit deal (the credit agreement, amendments and side letters, each running hundreds of dense technical pages) and extracting the full covenant package, covering both financial terms and operating restrictions.